**Q: External MCP on a HIPAA-ready Claude API org: allowed or blocked?**

Allowed, but with a coverage gap. External MCP (Model Context Protocol) is available to use on a HIPAA-ready Claude API organization. Sending data to third parties through it, however, isn't covered under Anthropic's Business Associate Agreement (BAA). Administrators who enable External MCP are responsible for ensuring that their workforce uses it in compliance with applicable legal obligations. This status differs from features such as the Batch API or Web Fetch, which HIPAA-ready API users cannot access at all. External MCP works, and the fact that it works does not bring the third-party data flow under the BAA.